**`CLAUDE_TEST_ENVIRONMENT_ID`**

`CLAUDE_TEST_ENVIRONMENT_ID` is the variable from which Claude Code's example end-to-end test script reads the ID of the self-hosted environment to test. The ID has the form `ccpool_...`. You can find it in the environment's detail dialog on the admin page, or take it from the response of the create-environment call. `CLAUDE_TEST_POOL_ID` is the legacy spelling, and the script falls back to it:

```bash
: "${CLAUDE_TEST_ENVIRONMENT_ID:=${CLAUDE_TEST_POOL_ID:-}}"
```

Self-hosted environments are in public beta on Team and Enterprise plans.